**I'm new to this and a bit lost. Once I've added Community Funding NZ, do I have to learn special commands, or can I type what I want?**

You can type what you want. Community Funding NZ, the New Zealand grant funder plugin from All Too Human, lets you ask in plain English, and your AI calls whichever of the plugin's tools it needs.

If you would like more structure, three built-in prompts guide the common jobs. The first finds funders for a project. The second prepares an application by working through the funder's own questions. The third drafts the application in the funder's language. The prompts are one route and plain-English requests are the other, and either is available to you.